**Q: Exact command to rerun Claude Enterprise MCP tunnel setup on Docker Compose, please. And how do I know it worked?**

A: Run it on the first host only, from the deployment directory. If setup needs no token, as with your own certificate authority (CA), this is all you run:

```bash
docker compose run --rm -T setup
```

Otherwise, or if you got a new setup token, use the version that prompts for it, and paste the token at the prompt:

```bash
(
  printf 'Setup token: '; read -rs API_TOKEN; echo
  export API_TOKEN
  docker compose run --rm -T -e API_TOKEN setup </dev/null
)
```

The log ends with `init completed successfully`. Keep `data/` in place beforehand, since it can hold a CA already on the tunnel.